**Finding what blocks a sandbox change in Claude Code**

Two different sources can cause the Claude Code error `Sandbox settings can't be changed here`: the `--settings` flag and managed settings. Their fixes differ, since you can remove keys from the flag yourself but an admin has to change managed settings. Identify the source before changing anything. Claude Code names it on the **Setting sources** line, which appears when you run `/status`. Whichever source that line lists, `Command line arguments` or `Enterprise managed settings`, is the one to fix.